**Splitting Claude organization automation between scripts and Terraform**

Pulling a usage report, sending an invite or managing Developer API keys belongs in code that calls the Admin API directly. Other Admin API work can be declared with the Anthropic Terraform provider's organization resources. A workspace and its people map to `anthropic_workspace` and `anthropic_workspace_member`. Service accounts use `anthropic_service_account` and `anthropic_workspace_service_account`. Federation is covered by `anthropic_federation_issuer`, `anthropic_federation_rule` and `anthropic_federation_rule_workspace`. An encryption key is `anthropic_external_key`, and an OpenTelemetry destination is `anthropic_telemetry_destination`.